Which web search settings are available in a Claude Messages API request depends partly on the tool version named in `type`. Choosing whether Claude searches directly or from code execution works on all versions through `allowed_callers`. Trimming nested search blocks from the response needs `web_search_20260318` or later, since earlier versions don't accept `response_inclusion`. Capping searches uses `max_uses`, localizing uses `user_location`, and domain control uses either `allowed_domains` or `blocked_domains`. All of these are optional additions to an entry named `web_search`.

```json
{
  "type": "web_search_20250305",
  "name": "web_search",
  "max_uses": 5,
  "blocked_domains": ["untrustedsource.com"]
}
```